After an agent has worked in a Claude Managed Agents session (beta), an application often wants that session's files. The Ruby SDK handles this in the files namespace: the session's ID serves as the scope, and the Managed Agents beta name accompanies the request. The method is `client.beta.files.list`, called with `scope_id:` and `betas: ["managed-agents-2026-04-01"]`, and its `.data` holds the entries.

```ruby
listing = client.beta.files.list(scope_id: session.id, betas: ["managed-agents-2026-04-01"])
first_file_id = listing.data[0].id
```